An engineering lead named Sven is looking over a memory add-on that his team wants for Claude Code. His question is at which moments it runs on its own.

For the Cognee Memory plugin, the answer is its list of hooks, which are points where the plugin runs in response to an event. It uses eight:

- `SessionStart` runs when a session starts.
- `UserPromptSubmit` runs when a prompt is submitted.
- `PreToolUse` runs before a tool call.
- `PostToolUse` runs after a tool call.
- `PreCompact` runs before a conversation is compacted.
- `Stop` runs when Claude finishes responding.
- `SessionEnd` runs when a session ends.
- `StopFailure` is listed without a description.

One stated use of hooks in Cognee Memory is that session memory is searched automatically on every prompt.